An engineer at a game studio wants the release pipeline on GitHub Actions to ask Claude for patch-note drafts without storing a secret in the repository settings. He edits the workflow file, then wonders where the Claude side gets configured and who has to do it.

The feature he needs is Workload Identity Federation (WIF), which lets CI code call the Claude API with short-lived tokens. WIF relies on an identity provider, a service that gives the job a signed token saying what it is, and GitHub Actions is one.

The setup takes place in the Claude Console, and an organization admin performs it. His next step is to ask the studio's admin. Each identity provider has its own guide, so the admin follows the one titled "Use WIF with GitHub Actions." A team with a different identity provider would have its admin follow that provider's guide.